"content cannot be empty if `is_error` is true" is a 400 `invalid_request_error` from the Claude Messages API. Although the message names only `is_error`, it covers both a `tool_result` with `is_error: true` and one with `status: "failed"`, the value that marks a failed result with async tools. The error occurs when `content` is missing or empty. Fix it by saying in `content` what failed.

```json
{
  "type": "tool_result",
  "tool_use_id": "toolu_example",
  "status": "failed",
  "content": "The export timed out."
}
```